`/autocompact` and `/scroll-speed` are two Claude Code slash commands that gained a slider in version 2.1.326. The slider shows every value and accepts the Home and End keys. It also takes clicks, but only in fullscreen mode, and it is laid out to fit narrow terminals.